**Q: Our mobile app would be simpler if it remembered the Claude `file_id` and sent it with each question. Any harm in that?**

Yes, and the Files API rule is firm: never accept `file_id` values from end users or other untrusted sources. Uploaded files are accessible to the whole workspace and aren't scoped to an end user. If your server forwards whatever ID the app supplies, one user could submit the ID of a file that someone else uploaded and read its content.

Treat file IDs as server-side references. Keep the mapping between users and their files in your application. The mobile app can then name a document by your own record for it, and your server checks ownership and looks up the `file_id` before building the Messages request.